**Q: Our Bedrock agent gets its skills from S3. What details about that folder can Terraform tell me?**

With the Anthropic Terraform provider, the `anthropic_beta_bedrock_agent` data source reads a Managed Agents agent on Amazon Bedrock and reports such a folder under `skills.s3_mount`. That object has three read-only fields, all of type String:

- `mount_path` says where the folder is mounted in the sandbox.
- `region` is the AWS Region of the bucket.
- `s3_uri` is the S3 folder itself, given with exactly one trailing `/`.

So `s3_uri` and `region` locate the folder in S3, while `mount_path` locates it inside the sandbox. `s3_mount` is one of two nested attributes in the `skills` list; the other is `sandbox_path`.